# How to Inspect and Change On-Call Kit Routines from the Channel

In the On-Call Kit, published at anthropics/oncall-kit on GitHub, routines are the standing instructions that a human pastes into an incident channel for Claude, such as the weekly handoff or the alert watch. According to `templates/routines.md`, they are managed from that same channel.

1. **List what is running.** Ask in the channel: "what routines are set up here?"
2. **Edit a routine.** Describe the change in the channel. Routines cover when and where work happens. A threshold or a format counts as policy and belongs in a pull request to the repository instead.
3. **Turn one off.** Name it, as in the template's example "disable the {{Friday rollup}}", where the braces hold a placeholder for the routine's name.

Anyone in the channel can do all three, and the kit states that this is by design.

**For a quick look,** open the routine registry. This is the "Standing work in this channel" canvas (or pinned note) that routine 4 asks Claude to maintain, and it gives the at-a-glance version of the answer to step 1. It records each routine's name, schedule, one-line purpose, live or shadow status and last-changed date. The weekly handoff includes a drift check, which verifies that the registry still matches what is actually installed.

**For current status rather than configuration,** no routine has to be created. Anyone can ask directly, for example "@Claude what's the state of things — safe to merge?" The kit notes that on-demand answers of this kind need no standing routine.